**400 validation error when adding an agent to `predefined_agents`. That agent has its own subagents. Related?**

Yes, that is the cause. Claude Managed Agents (beta) allows one level of delegation, so an agent that appears in a `predefined_agents` list can't have `multiagent` set in its own definition. A create or update request that references such an agent fails with a 400 validation error.

Moving the entry to the other list doesn't help, because the rule applies equally to `subagents.predefined_agents` and `workflows.predefined_agents`. Flatten the structure instead: reference an agent that has no `multiagent` block, and list the helpers it would have called directly on the lead agent, within the limit of 20 unique agents per list.